# Worked example: prepaid annual credit on the Claude Team plan for scientists

A chemistry PI manages a standard Claude Team plan that is billed annually. Partway through the term, she is verified for the Claude Team plan for scientists, the discounted Team subscription for academic and non-profit research groups. She goes to **Settings > Account** and, under **Program verifications**, applies the discounted pricing to her plan.

The portion of the prepaid year that her lab has not used turns into a credit on the workspace's billing account. Nothing is sent back to the payment method she originally used, because this is an account credit and not a refund. For the arithmetic below, suppose the credit is $200. That amount is only an illustration, and the calculation counts seat charges alone.

**Case A: four Premium seats and six Standard seats.** Premium seats are $15 per user per month and Standard seats are $0, so the seats come to 4 × $15 = $60 each month. The credit is put toward each monthly invoice automatically until none remains.

| Month | Seat charge | Credit used | Credit left | Left to pay |
|---|---|---|---|---|
| 1 | $60 | $60 | $140 | $0 |
| 2 | $60 | $60 | $80 | $0 |
| 3 | $60 | $60 | $20 | $0 |
| 4 | $60 | $20 | $0 | $40 |

The PI does not have to request any of these deductions.

**Case B: ten Standard seats.** With no Premium seats, every seat costs $0 per user per month, and each monthly invoice is $0. There is no charge for the credit to offset, so all $200 remains on the account until one is generated.